Before a weekend migration, Sven wants Anthropic to stop sending event notifications to a server that will be offline. He assumes they will pile up and arrive on Monday.

He can stop them, but they will not pile up. On a Claude API organization webhook endpoint, setting `state` to `"disabled"` halts deliveries, and any event that happens while the endpoint is disabled is never delivered. The body for `POST /v1/organizations/webhooks/{webhook_endpoint_id}` is:

```json
{"state": "disabled"}
```

If missing an `external_key.failed` event over the weekend is unacceptable, Sven can instead keep the endpoint enabled and change `url` to another HTTPS receiver for the duration. Either request must carry the beta header `anthropic-beta: webhooks-2026-10-07`, since organization webhook endpoints are in beta.